# Worked example: two sessions writing to one memory store

Suppose two terminals each run `./start.sh` from the `docker-memory` self-hosted sandbox demo in anthropics/claude-quickstarts, and two concurrent sessions, A and B, attach the same memory store (server-held files that persist across sessions) with `access: read_write`. Each container has its own copy at `/mnt/memory/user-preferences`, kept in step with the server by the Python SDK's `EnvironmentWorker`.

The copies are compared with the server at reconcile time. That happens every 15 seconds, with the check made after each tool call, and once more when a session ends cleanly. `memory_sync_interval` on `EnvironmentWorker` changes the 15-second figure. Every decision in a reconcile is made file by file.

**Different files.** A edits one file and B edits another. At A's reconcile, its edit is a local-only change and uploads. At B's next reconcile, B's own edit uploads, and A's edit, a remote-only change from B's side, downloads. The two sets of work merge cleanly.

**Same file, conflict found at reconcile.** Both edit one file and A's version reaches the server first. B then has a same-file conflict, which is resolved by taking the server version and issuing a warning.

**Same file, racing uploads.** Each upload carries a `content_sha256` precondition. The session that loses the race has its push dropped, and the file is not corrupted.

With the store's ID in `$store`, this command shows what the server ended up holding:

```sh
ant beta:memory-stores:memories list --memory-store-id "$store" --view full
```